**Suppose Claude streams me a tool call I can't parse. Do I drop it and move on, or does Claude need to hear about it?**

Tell Claude. Fine-grained tool streaming (`eager_input_streaming` set to `true` on the Claude Messages API) can leave you with invalid or incomplete JSON once the fragments are joined. You can't run the tool on that input, so answer the call with a `tool_result` block whose `is_error` is `true`. Its `content` can carry the raw input wrapped as `{"INVALID_JSON": "..."}` and serialized to a string.

One case is handled the opposite way. A call to a strict tool can have its block stay open with the input cut short. That call gets no error report: leave it out of your next request altogether.